**Q: We maintain a big library of JSON Schemas, and I assumed any valid one can be dropped into a strict Claude tool unchanged. True?**

Not necessarily. For strict tool use in the Claude API (a tool defined with `strict: true`, whose inputs then follow its schema), the `input_schema` is written in standard JSON Schema format, so there is no new syntax to learn. It comes with limitations, though: only a subset of JSON Schema is supported. A schema being valid JSON Schema therefore doesn't tell you that all of its features are available in strict mode.

A known-good starting shape is an object with `properties` of type `string`, an `enum`, `description` text, a `required` list and `additionalProperties` set to `false`. Review your existing schemas against the supported subset before marking those tools strict.